**Q: srt already refuses names that resolve to loopback, so I figure my whole private network is off limits by default too. Correct?**

That is mistaken. In Anthropic Sandbox Runtime (srt), the resolved-address check compares the address behind an allowed hostname with a denied set before a direct dial. That set covers loopback, link-local, the host's own addresses and IPs listed in `deniedDomains`. Other private ranges are covered only if you list them in `deniedResolvedAddresses`.

The gap matters most with wildcard entries. If you allow a wildcard on a domain whose DNS you do not control, names under it can be aimed at services on your LAN. Listing your private ranges in `deniedResolvedAddresses` brings them under the check.